**`webhooks.list` and `webhooks.delete` (Anthropic Python SDK, beta)**

`client.beta.organization.webhooks.list(**params)` lists an organization's webhook endpoints through GET /v1/organizations/webhooks and returns a `SyncPage[BetaOrganizationWebhookEndpoint]`. That page type differs from the `SyncPageCursor` that the connector and telemetry destination list methods return. `client.beta.organization.webhooks.delete(webhook_endpoint_id)` deletes an endpoint through DELETE /v1/organizations/webhooks/{webhook_endpoint_id} and returns a `BetaDeletedOrganizationWebhookEndpoint`. Both are beta methods of the Anthropic Python SDK, called on the SDK client `client`.

```python
page = client.beta.organization.webhooks.list()
deleted = client.beta.organization.webhooks.delete(webhook_endpoint_id)
```